**`claude_code.skill_activated` (Claude Code OpenTelemetry event)**

`claude_code.skill_activated` is logged whenever a skill is invoked in Claude Code, both when Claude calls it through the Skill tool and when you run it as a `/` command. `invocation_trigger` records how it started: `"user-slash"`, `"claude-proactive"` or `"nested-skill"`. `skill.source` records where the skill was loaded from, for example `"bundled"`, `"userSettings"`, `"projectSettings"` or `"plugin"`. `skill.kind` is `"workflow"` for a workflow skill and is absent for any other skill.